Months ago, a structural biologist wrote a short list of what Claude can and can't do, and he has consulted it ever since. He now suspects that the list is out of date.

Capabilities change all the time, so a habit serves him better than a fixed list. Claude Academy's "AI Fluency for Scientists (beta)" calls the habit "feeling around" the edge of Claude's capabilities. It has three moves: try something, see where it stops working, and ask Claude why. One 7-minute lesson, "Give Claude persistent context", gives practice. The learner tells Claude to answer in tables, opens a new chat with memory off, likely finds that the tables have stopped, and asks Claude what it would take to keep them. He can repeat the same three moves on his own tasks.